To study how tools work with Claude, a learner on Claude Academy can follow a series of lessons that goes from tool functions and JSON Schema for tools to handling tool use responses, running the functions and sending back tool results. The same series addresses multi-turn conversations with tools, multiple tools, batch tool use, structured data with tools, flexible tool extraction and the text editor tool. These lessons make up the "Tool use" module of the course "Claude with Amazon Bedrock".